**Knowing when a listing of external keys is complete**

Code that walks through every external key config in an organization on the Claude API needs a signal to stop. That signal is a null cursor: while further results exist, the response carries an opaque string, and once they run out it carries null. The field holding the cursor is `next_page`. It sits beside `data`, the array of `BetaExternalKey` objects, in the response of the beta List External Keys endpoint (`GET /v1/organizations/external_keys`).